**The `--environment` flag and the default environment**

`--environment` is the Claude Code CLI flag that serves as a per-session override for the `remote.defaultEnvironmentId` setting, which names the default cloud environment for cloud sessions created from the CLI. When you pass `--environment` with a self-hosted environment ID, one that starts with `ccpool_`, the flag takes precedence over the setting. That precedence applies to the one cloud session the command creates.